Translating a Python webhook-woken worker for self-hosted Claude Managed Agents into TypeScript changes the spelling but keeps the structure. Snake_case keyword arguments become camelCase keys in an options object. The delivery check turns into `client.beta.webhooks.unwrap(body, {headers})`. Emptying the queue falls to `client.beta.environments.work.poller({environmentId, environmentKey, ...})`, where the remaining options are `blockMs: null, reclaimOlderThanMs: 2000, drain: true, autoStop: false`. Each claimed item, which Python sends to `handle_item`, goes to `handleItem({workId, environmentId, sessionId, environmentKey, workSecret: work.secret})`.